**Q: What does Claude get asked to decide in the Claude Code Action issue triage example?**

The example prompt in the Claude Code Action solutions guide sets four tasks, to be done after Claude reads the newly opened issue:

```
1. Determine if it's a bug report, feature request, or question
2. Assess priority (critical, high, medium, low)
3. Suggest appropriate labels
4. Check if it duplicates existing issues
```

So there are three issue types to choose from and four priority levels, running from critical down to low. Duplicates get one more instruction at the end of the prompt: if the issue appears to be a duplicate, Claude is told to post a comment mentioning the original issue.